Kwame, a solo plugin author, hears that his Claude Code slash command feels slow. He is thinking of gathering usage numbers to learn how long runs take.

Both halves of his plan fall under Quality Standards in `marketplace-considerations.md`, the marketplace reference in the plugin-dev plugin's command-development skill (anthropics/claude-plugins-official). A distributed command should be performant, which means reasonable speed and efficient use of resources. It should also be ethical, which means respecting privacy and user consent.

The file's analytics notes list average execution time and failure rates among the things to track for improvement, and they set these limits:

```markdown
Privacy-preserving:
- No personally identifiable information
- Aggregate statistics only
- User opt-out respected
```

Before shipping a fix, Kwame can also check "Performance acceptable" and "Privacy considered" on the file's pre-release checklist.